**The key limit in the Claude for Government tenant admin portal**

The tenant admin portal of Claude for Government, which only tenant administrators can open, has a limit of 50 active API keys. The limit counts keys created in that portal whatever they read, so a key for the **Compliance activity feed** counts alongside the others. It is the tenant portal's own limit and is separate from the key limit that applies to each organization.